**What error does my Swift app get when Claude is rate limited or overloaded, and what do people usually do about it?**

Both surface as `LanguageModelError.rateLimited`. The Claude for Foundation Models Swift package (beta) maps some Claude API errors onto Apple's `LanguageModelError` cases: rate limit errors (HTTP 429) and overloaded errors (HTTP 529) share the `.rateLimited` case. A request that runs past the configured timeout has its own case, `.timeout`.

After catching `.rateLimited`, apps commonly do one of three things. They fall back to `SystemLanguageModel`, Apple's on-device model, for that turn. They queue the request. Or they show the user a way to retry.